# Prompt review: two Claude Tag setup messages for a campaign channel

A marketing lead drafted two Slack messages for Claude Tag, the `@Claude` assistant, and asked a teammate to review them before posting.

**Draft 1, a weekly metrics post**

```text
@Claude every Monday at 9, post the campaign numbers.
```

*Review:* The time has no timezone, and Claude Tag schedules run in UTC, so one has to be named. The draft also doesn't say which numbers, which period, or which format. Use this version, which needs a data warehouse connection such as BigQuery or Snowflake to run its queries:

```text
@Claude every Monday at 9am Eastern, post last week's campaign metrics as a chart: signups by campaign, week-over-week change, and a two-line note on anything unusual.
```

**Draft 2, brand voice**

The second message opened with `@Claude remember for this channel:` and continued with a section-by-section retelling of the team's entire style guide.

*Review:* The opening phrase is correct. "Remember for this channel" saves what follows to channel memory, the set of entries that applies to everyone's threads in the channel. The trouble is the body, because a full style guide shouldn't be re-described in memory. Post a link to the document in the channel, or store it in a connected tool that Claude can read, and let Claude work from the guide itself.

Memory suits a few compact rules, so cut the message down to something like this:

```text
@Claude remember for this channel: headlines use sentence case, "sign up" is the verb and "signup" is the noun, and the product is never called a platform.
```

The lead posted both revised messages and linked the style guide in the campaign channel.